**How far the grant backoff reaches**

The grant backoff in Claude Managed Agents begins after an authorization server refuses a workload authorization grant (beta), the short-lived JWT that Anthropic signs to identify an agent and its organization. Anthropic holds off before sending another grant, and this applies even to new sessions. Another message to the session tries again. Replacing the `wag` credential is the way to have a new token requested immediately.